**A `document` block and a `text` block in one user message**

Paired in a single user message's `content` array, a `document` block and a `text` block ask Claude about a file uploaded to the Claude Files API. The `document` block identifies the file by `file_id`, and the `text` block carries the instruction. Below, `file` is the result of `client.files.upload` in the Anthropic Ruby SDK, which needs version 1.64.0 or later and no beta header.

```ruby
message = client.messages.create(
  model: :"claude-opus-5-6",
  max_tokens: 16000,
  messages: [{
    role: "user",
    content: [
      { type: "document", source: { type: "file", file_id: file.id } },
      { type: "text", text: "Summarize this document." }
    ]
  }]
)
```